A tabletop game companion tracks a months-long campaign. Once the API has condensed the story so far, the developer wants to send just that recap and drop the old turns.

She uses message threads (beta) with compaction at a token threshold, where the API writes the summary into a `compaction` block. Threads accept it on the Claude API, Claude Platform on AWS, and Claude in Microsoft Foundry. Left alone, the SDK thread helper replays everything or stops using `thread`, so she does this herself:

1. Confirm that the block's `content` is not `null`.
2. Take the helper's params (`thread.params` in Python).
3. Set `messages` to one `assistant` message containing only the block, and start a new thread from those params.

If `stop_reason` is `"refusal"`, the helper takes back the messages given to that call, so she includes them in her next request.